Async tools on the Claude Messages API apply only to custom tools that the request defines. An async call is one whose first result has `status: "running"`, with the outcome following later. Nothing in the definition changes for this, so an ordinary entry in `tools` qualifies:

```json
{
  "name": "run_tests",
  "description": "Run the test suite of one package. A run takes minutes.",
  "input_schema": { "type": "object", "properties": { "package": { "type": "string" } }, "required": ["package"] }
}
```

A call whose tool the request no longer defines can't be async.